# Side by side: ZDR and HIPAA status for Managed Agents outcomes

Outcomes, the beta feature of Claude Managed Agents that has an agent iterate until a grader accepts its work against a rubric, carry two data handling statuses. Both read "Not eligible", but they differ in their exceptions.

| | Zero data retention (ZDR) | HIPAA |
| --- | --- | --- |
| Status | Not eligible | Not eligible |
| Exception | Self-hosted Managed Agents under Legacy ZDR | None listed |
| Added detail | Sessions are stateful; transcripts persist until deleted | Covers all Managed Agents sub-features |

**Reading the ZDR column.** The exception has two conditions, and both must hold: the deployment is self-hosted Managed Agents, and it falls under Legacy ZDR. Any other use of outcomes is outside ZDR. A session is a stateful resource, so its transcript stays stored. Clearing that transcript takes a deletion by the developer, and this is as true for a session that pursued an outcome as for a purely conversational one.

**Reading the HIPAA column.** The Legacy ZDR exception appears only under ZDR. If a workload must be HIPAA eligible, outcomes cannot serve it, and moving to a different Managed Agents sub-feature gives the same answer, because the status applies to all of them.

**Where the terms apply.** The applicable endpoints are these three:

- `/v1/agents`
- `/v1/sessions`
- `/v1/environments`

Each of them is ineligible for HIPAA. Each is also ineligible for ZDR, apart from self-hosted Managed Agents under Legacy ZDR, which is eligible.